`meeting-bot` is the single service in the Docker Compose file (version '3.8') from the Meeting SDK Linux reference of the partner-built Zoom plugin in anthropics/knowledge-work-plugins. It is built from the current directory, points `PULSE_SERVER` at a PulseAudio Unix socket, mounts the config file and the host's pulse directory, and uses host networking.

```yaml
version: '3.8'
services:
  meeting-bot:
    build: .
    environment:
      - PULSE_SERVER=unix:/run/user/1000/pulse/native
    volumes:
      - ./config.txt:/app/demo/bin/config.txt
      - /run/user/1000/pulse:/run/user/1000/pulse
    network_mode: host
```